A 400 error on Amazon Bedrock or on Claude Models on Google Cloud (Google managed) can come from the beta chosen for fallback credit, the beta feature that gives a refusal a token to redeem on a retry with another model. Four betas turn on the token fields. The one that these two platforms answer with a 400 is `server-side-fallback-2026-07-01`.